**Subagents, cross-session messaging, and Git worktrees**

Subagents, cross-session messaging, and Git worktrees are alternatives to Claude Code agent teams, the experimental feature in which a lead session coordinates teammate instances. Subagents spawn helper agents for research or verification within your session, and they are better for tasks that don't need inter-agent coordination. Cross-session messaging lets Claude pass findings between the sessions you run yourself. Git worktrees let you run multiple Claude Code sessions yourself without automated team coordination.